The **Customer use** label covers every Claude-based product that people outside your company use. It makes no difference whether the product is a promptable offering, meaning one where those people prompt the model and receive open-ended responses. Products under this label fall outside Anthropic's data retention exemption, which lets internal-use organizations with Legacy zero data retention use supported Covered Models (models that require data retention) under it. An organization gets the label during Finish setup of the Enterprise Frontier Safeguards (beta) application, and from then on you can't remove it yourself.